**When Claude sees the original output despite a hook rewrite**

If a Claude Code `PostToolUse` hook supplied replacement output for a built-in tool and Claude got the real result anyway, a shape mismatch can be the cause. A plain string doesn't fit, because built-in tools produce structured objects. A replacement for `Bash` should mirror its four fields:

```json
{"stdout": "[redacted]", "stderr": "", "interrupted": false, "isImage": false}
```

MCP tools take either a string or content blocks in an array, like `[{"type": "text", "text": "[redacted]"}]`. In both cases the value belongs in `updatedToolOutput`.